**Interview question: estimate the input tokens of a bash tool request**

*Question.* A Python service lets Claude search a large repository:

```python
client = anthropic.Anthropic()

response = client.messages.create(
    model="claude-opus-5-6",
    max_tokens=1024,
    tools=[{"type": "bash_20250124", "name": "bash"}],
    messages=[{"role": "user", "content": "Find every TODO in the Python files."}],
)
```

What does the tool add to token usage, and where is the risk?

*A strong answer* separates three components.

1. **The tool definition.** On Claude Opus 5.6 it adds 325 input tokens, the figure for Claude 4.7 and later models and Claude Mythos Preview. Claude 4.6 and earlier models, such as `claude-sonnet-4-6`, add 244.
2. **The tool use system prompt.** This per-model prompt is charged whenever a request contains any tool, on top of the definition.
3. **What comes back.** Command output on stdout and stderr, error messages and large file contents consume further tokens.

The candidate should notice that only the third part varies with the task. A search shaped like `find . -name "*.py" | xargs grep "pattern"` returns every matching line. Sizing data files with `wc -l *.csv && ls -lh *.csv` costs less than returning the files' contents, and a backup with `tar -czf backup.tar.gz ./data` leaves its result on disk.

*Follow-up.* What happens if the search output is enormous?

The bash tool is client-run, so the service places that output in a `tool_result` block. The Claude API applies no truncation and rejects an oversized request. The service has to shorten the output before sending it.

*A weak answer* quotes one overhead number for all models or assumes that the API clips long results.